A video-captioning service had an agent halted automatically in the middle of a long job on its self-hosted Claude Managed Agents server. An administrator brought the agent back, and the developer expected the sessions' sandboxes to be there as before. They were gone.

This is how a pause from risk detection works. Risk detection reviews agents' recent sessions for risks, and with **Auto-pause** turned on it can pause an agent. A pause in self-hosted Claude Managed Agents does three things:

- It stops all of the agent's running sessions.
- It blocks new sessions for that agent.
- It ends the sandboxes of all of the agent's sessions.

Clicking **Resume** on the agent's page doesn't restore those sandboxes. Teams with long-running jobs should account for that loss before they confirm **Auto-pause** under **More actions** on the **Risk detection** page.